Error handling won't catch this failure: a build finishes, the application sends its outcome, the Claude Messages API accepts the request, and Claude calls the `wait` tool without telling the user how the build went. In a conversation that uses async tools (slow calls answered first with `status: "running"`, then with a late `tool_result`), one possible cause sits just before that late result in `messages`. It's a stored response whose `content` has no blocks, known as an empty response. The API tolerates it there, but the application should omit it.